**Q: Command to halt a Claude Code background session? Muscle memory says `kill`.**

Your muscle memory works. The command is `claude stop <id>`, and Claude Code accepts `claude kill` as well. Pass the ID of the background session you want to stop:

```bash
claude stop 7c5dcf5d
```

Stopping is separate from removing. `claude rm <id>` is the command that takes a background session off the list, and a stopped session can be started again with `claude respawn <id>`, which handles both running and stopped sessions.